A finance controller at a media company already receives invoices from Anthropic. Her data team has begun using the Claude-powered agents in ClickHouse Cloud, a fully managed analytical database, and she asks whether that Claude usage can be billed by Anthropic as well.

ClickHouse Cloud supports linked billing, which is in beta. It has one stated condition: Anthropic must bill the customer's Claude Platform organization directly. If that holds, the customer can link the organization in ClickHouse Cloud, and Anthropic then bills the customer for the Claude usage there. The controller's first step is therefore to confirm that her company's Claude Platform organization is billed directly by Anthropic. Once that is confirmed, the link itself is made in ClickHouse Cloud.